A developer at a consultancy is grouping Claude projects by the labels attached to them. His script puts every project that comes back with no labels into a bucket called "unlabeled," and he is about to send that bucket to team leads for cleanup.

The field he is reading is `tags` in the Claude Compliance API's project details. Its type is `map[string]`: each tag key's text is mapped to its value's text, so both sides of every entry are plain strings.

His bucket name claims too much. The map is empty when tags aren't served for the project, so an empty map doesn't always mean that the project has no tags. A more accurate name would be "no tags returned," since some of those projects may in fact be tagged.